`DISABLE_EXTRA_USAGE_COMMAND` is a Claude Code environment variable that hides the `/usage-credits` command when set to `1`. That command lets users purchase additional usage beyond rate limits. A separate variable, `DISABLE_UPGRADE_COMMAND`, hides the `/upgrade` command when it is set to `1`. To hide both commands for a terminal session, export the two variables before starting Claude Code:

```bash
export DISABLE_EXTRA_USAGE_COMMAND=1
export DISABLE_UPGRADE_COMMAND=1
claude
```